Handler order matters in the Python, TypeScript, and C# Claude SDKs, because catching a class catches its subclasses as well. A general 429 handler placed first (`RateLimitError`, or `AnthropicRateLimitException` in C#) also takes spend-cap errors. Each error code, which names one cause of an error, has a dedicated class, and the narrower one belongs above the general one. For the spend cap, that means `Anthropic.Models.AnthropicEnforcedSpendLimitReachedException` in C#, `Anthropic.EnforcedSpendLimitReachedError` in TypeScript, and `anthropic.EnforcedSpendLimitReachedError` in Python.